**Zoom Phone, user OAuth. Do I have to set the callback URL in `.env`?**

Yes. According to the Zoom Phone reference in the partner-built Zoom plugin for Claude, the variable is `ZOOM_REDIRECT_URI`, it holds the OAuth callback URL, and it is listed as "Yes (user OAuth)" in the Required column. The requirement is therefore tied to user OAuth. To find the value, check the OAuth redirect/allow list for your app in Zoom Marketplace. It sits alongside the two required credentials, `ZOOM_CLIENT_ID` and `ZOOM_CLIENT_SECRET`, among the standard `.env` keys.